**Workspace creation with a workspace-limited AWS KMS key**

Workspace creation on Claude Platform happens without the key when the intended AWS KMS customer-managed encryption key (CMEK) is limited to listed workspaces. The reason is the required order: the workspace's compartment ID, which identifies it in the key policy, must be added to that policy before the key is attached. Attach the key once the policy names the new workspace.